Approving a paused tool call and reporting a custom tool's output are different jobs, but a TypeScript client for Claude Managed Agents does them with a single method. The client builds either a `user.tool_confirmation` or a `user.custom_tool_result` event, places it in an array, wraps that array in an object under the key `events`, and passes the object after the session ID. The method that takes these arguments is `client.beta.sessions.events.send`, part of the SDK's beta namespace.

```typescript
await client.beta.sessions.events.send(session.id, {
  events: [
    {
      type: "user.custom_tool_result",
      custom_tool_use_id: "sevt_abc123",
      content: [{ type: "text", text: "All 42 tests passed." }],
    },
  ],
});
```